**Can I keep my existing egress gateway image when I upgrade?**

*We built the egress gateway image once when we installed self-hosted Claude Managed Agents on Kubernetes. I assumed it was a one-time job and I could leave it alone.*

It isn't a one-time job. Using the egress gateway on Kubernetes is one of the customizations that adds a step to every upgrade of self-hosted Claude Managed Agents. Each time you move to a new release, build the egress gateway's image and push it. The tag matters: give it the same tag as the new release's other images. Do this build and push while the old release is still running.